Reviewing permissions for a bike-share operator's analytics role, an engineer finds an AWS IAM deny on `aws-external-anthropic:Create*`, `Update*` and `Delete*`, with a comment saying that callbacks are locked. On Claude Platform on AWS those callbacks are webhooks, and the comment is wrong about one route.

`POST /v1/webhooks/{id}/regenerate_signing_secret` is authorized by `RotateWebhookSecret`. Its name begins with "Rotate", so none of the three wildcards match it, and a policy denying those patterns still allows the signing secret to be rotated. The engineer replaces the webhook portion of the policy with an explicit deny list:

```text
aws-external-anthropic:CreateWebhook
aws-external-anthropic:UpdateWebhook
aws-external-anthropic:DeleteWebhook
aws-external-anthropic:RotateWebhookSecret
```

Denying these four actions blocks every write route under `/v1/webhooks`. The read actions `GetWebhook` and `ListWebhooks` are not on the list, so this deny leaves them alone.